If Claude asks for a click and nothing happens on screen, look at your own executor, since the Claude API never performs that click itself. The desktop lives on infrastructure that the developer provides, and the developer's code runs each requested action. Anthropic handles screenshots and action requests in real time, without hosting the desktop and without retaining the data. This division of labor defines computer use, the client-side tool that lets Claude operate a desktop.